**What are the prerequisites and steps for a Claude Tag on-call agent like Anthropic's?**

Sachin Malhotra of Anthropic's Continuous Integration team summarized four steps in his August 18, 2026 article:

1. Have a Claude Team or Claude Enterprise plan.
2. The organization owner adds Claude to the on-call Slack channel via Claude Tag.
3. The organization owner also helps connect Claude in that channel to the appropriate connectors and GitHub repo, and sets up Claude Code Remote.
4. Add Claude to your incident channel and instruct it to monitor for incidents and immediately triage.

Two of the four steps depend on the organization owner, so an on-call engineer will need that person's involvement.